The IAM policy for Cross Account Access in Zoom Video SDK BYOS (Bring Your Own Storage) has two statements, as given in the Zoom plugin for Claude. `S3BucketList` covers the bucket itself, and `S3ObjectAccess` covers the objects inside it:

```json
{
  "Version": "2012-10-17",
  "Statement": [
    {
      "Sid": "S3BucketList",
      "Effect": "Allow",
      "Action": ["s3:ListBucket", "s3:GetBucketLocation"],
      "Resource": "arn:aws:s3:::your_bucket_name"
    },
    {
      "Sid": "S3ObjectAccess",
      "Effect": "Allow",
      "Action": ["s3:GetObject", "s3:PutObject", "s3:DeleteObject"],
      "Resource": "arn:aws:s3:::your_bucket_name/*"
    }
  ]
}
```